Thinking already present in a Claude API conversation becomes invalid, on models with preserved thinking, when an intermediary collects a mid-conversation operator instruction and relocates it to the top-level `system` field. Such an instruction looks like this in `messages`, on a model that accepts system messages:

```json
{
  "role": "system",
  "content": "Plan mode is off. You can edit files."
}
```

Libraries, proxies and gateways avoid the damage by not moving any `role: "system"` message from the place where the caller put it.